`enabled` on the `web_fetch` and `web_search` tools of Claude Managed Agents should be true in one case only: the job, as it was described, needs the web. General-purpose and open-ended agents leave both off, and the user should be told how to switch them on. In Python, the off state is written in the `configs` list of the `agent_toolset_20260401` toolset:

```python
"configs": [
    {"name": "web_fetch", "enabled": False},
    {"name": "web_search", "enabled": False},
]
```